A backend developer for a hiking-club platform is designing a cleanup job. His draft says: when a message arrives that a member has disconnected the platform from Claude or closed their Claude account, mark that member inactive. He assumes the message will always come.

That assumption needs to go. Developers using Sign in with Claude, the beta feature that lets people sign in to an app with their Claude account, should not rely on Anthropic to notify them when someone unlinks their app or deletes their Claude account. Both events are covered by the warning. His platform's handling of member records therefore has to work without such a notice. It also matters for members themselves: those who signed up with Claude have no password with the platform, so he should give them a way to recover their account.